**Design note: why predicting Claude's resized image size takes a search**

A function that predicts the size the Claude API resizes an image to, `resized_size(width, height, max_edge, max_tokens)`, needs the model's two limits: 2576 px and 4784 visual tokens for Claude 4.7 and later models, or 1568 px and 1568 tokens for all others. Its core is this Python test, where `max_edge` and `max_tokens` hold those limits:

```python
import math

def fits(w, h, max_edge, max_tokens):
    return (math.ceil(w / 28) * 28 <= max_edge and math.ceil(h / 28) * 28 <= max_edge
            and math.ceil(w / 28) * math.ceil(h / 28) <= max_tokens)
```

Each side is rounded up to a multiple of 28 and compared with the edge limit. The product of the two ceilings is the image's visual-token cost. Because of the ceilings, that cost moves in steps as the size changes.

The procedure has three branches. A size that already fits is returned untouched. When height exceeds width, the dimensions are swapped, solved recursively and swapped back. Otherwise, with `aspect = width / height`, a binary search starts from `lo = 1`, which always fits, and `hi = width`, which never does. Each candidate width `w` is tested with height `max(round(w / aspect), 1)`, and the largest passing width is the answer. The result is the size before padding.

Two known standard-tier results make good tests. A 1920x1080 screenshot should give 1456x819. A 1075x1520 scan should give 924x1307, which exercises the portrait branch and shows a resize occurring with both sides below 1568 px.